**In a Claude Approvals rule, does `seats: 2` mean two reviewers on top of the author?**

No, the author can be one of the two. Take these lines from a rule in `.claude/approvals.yml`, the Claude Approvals policy file:

```yaml
    paths: ["**"]
    verdict: { claude: comments, seats: 2 }
```

The `paths` pattern `"**"` matches every file, so the rule has the whole repository in scope when it sits in the root policy file. The `verdict` says what a matching pull request needs. With `seats: 2`, two people have to approve, and the pull request's author can count toward that number. With `claude: comments`, Claude's part is to comment.